**Where inference runs and whether Claude uses a member's location**

Two geography-related values in a Claude organization's effective settings answer different questions. One concerns whether Claude may use a member's approximate location at the level of city or region, set by admins as "Location metadata". The other concerns whether inference is confined to the United States, labeled "US-only inference" and reported for Claude Enterprise organizations. The Claude Compliance API returns them from `GET /v1/compliance/organizations/{organization_id}/settings` as `location_metadata_enabled` and `us_only_inference_enabled`.